**I ran only the first turn of the Claude Cookbook vulnerability detection agent and there's no `THREAT_MODEL.md` on disk. Did it fail?**

It behaved as instructed. The first turn, called the bootstrap, ends its instructions with "Do not write any files yet." In this April 22, 2026 recipe (Python Claude Agent SDK, `claude-opus-4-7`), the bootstrap prompt tells the agent that no application owner is available yet. It has the agent read `canary.c`, the small C sample with planted bugs, and emit a draft threat model in the five-part schema from source code alone.

The prompt also asks the agent to be explicit in section 5, "Open questions", about what it could not determine from the code. You get the draft as response text. `THREAT_MODEL.md` is written only in the later interview turn, after the owner's answers are supplied.